**Q: Quickest way to get the value that goes after `@` when installing a third-party Claude Code plugin?**

Read the output of the add command. After `/plugin marketplace add <owner>/<repo>` has added a marketplace (a catalog of plugins) in your Claude Code session, Claude Code prints that marketplace's name. Type exactly that name after the `@`:

```
/plugin install <plugin>@<marketplace-name>
```

The printed value is the `name` field of the marketplace's `marketplace.json`, so opening that file in the repository gives you the same answer if you missed the output. Since Anthropic doesn't review third-party marketplaces, read the Claude Code "Plugin security and trust" guidance before you add one.